**I read through SEP-2575 looking for the new session rules for MCP and found nothing. Isn't that the proposal that redefines sessions?**

No, sessions are outside its scope. SEP-2575 ("Make MCP Stateless", created 2025-06-18) focuses exclusively on removing the Model Context Protocol's initialization handshake and supplying stateless alternatives for three jobs: version negotiation, discovery and capabilities.

Session management is addressed separately by two other proposals, SEP-2322 and SEP-2567. That holds for both transport-level and application-level session management. Go to those two for session questions, and use SEP-2575 for topics such as the per-request protocol version or the `server/discover` RPC. SEP-2575 is a Final, historical record of the accepted design, and the current MCP specification holds the authoritative requirements.